**Row 5 of the Security posture decision table: not in effect**

Row 5 of the Compliance API's daily check, which compares stored attestation activities with current Security posture results, gives the verdict Expected. It fits when the newest activity is `attested`, `changed`, or `renewed`, its `created_at` equals `attested_at`, and `state` is `review_due`, `check_passing`, or `setting_changed`. The attestation is not in effect. Act once on each new state without waiting for an activity, and reset that tracking when `state` returns to `in_force`.